# How to send a message to a Managed Agents session and print the reply with `ant`

This procedure uses the Anthropic CLI (`ant` 2.14.1 or later) and `jq`. It assumes that `$SID` contains the ID of an existing Managed Agents session.

**1. Hold the event stream open.** Process substitution parks the stream on a file descriptor, and a short wait follows.

```sh
exec {stream}< <(ant beta:sessions:events stream --session-id "$SID" \
  --transform '{type,text:content.#(type=="text").text,err:error.message}' --format jsonl)
sleep 1
```

**2. Send the message.** The `send` subcommand reads its request body as YAML from stdin, so a heredoc works. The body is an `events:` list, and each user message carries a `content:` list of blocks.

```sh
ant beta:sessions:events send --session-id "$SID" > /dev/null <<'YAML'
events:
  - type: user.message
    content:
      - type: text
        text: Summarize the repo README
YAML
```

**3. Read events, then close the descriptor.**

```sh
while IFS= read -r -u "$stream" event; do
  case $(jq -r .type <<<"$event") in
    session.status_idle|session.status_terminated) break ;;
    session.error) printf '\n[Error: %s]\n' "$(jq -r '.err // "unknown"' <<<"$event")" ;;
    agent.message) jq -r '.text // empty' <<<"$event" ;;
  esac
done
exec {stream}<&-
```

The `case` statement branches on each event's `type`. Text from an `agent.message` is printed, and `// empty` prints nothing when the text is absent. Either `session.status_idle` or `session.status_terminated` ends the loop.

The `session.error` branch has no `break`. It shows the value of `err`, which the transform copied from `error.message`, or `unknown` when there is none. Reading then continues, since the session may retry after the error.